**Q: Strange one. POST requests to `api.example.com` worked in our Claude Tag sessions because the environment permitted them. I added an allow rule for that host to our Bundle and now they fail. An allow rule can only add access, right?**

No, it can also take access away. When a Bundle Domain (a Bundle's network rule, created with the Claude API's beta endpoint `POST /v1/organizations/claude_tag/bundles/{bundle_id}/domains`) allows a named host, it covers only `GET`, `HEAD` and `OPTIONS` by default. It also stops other methods that only the environment allowed, which matches what happened to your `POST` calls.

A rule that must carry `POST` has to list it in `match.methods`, or set `methods` to null to cover every method.

```json
{
  "action": {"type": "allow"},
  "match": {
    "hosts": ["api.example.com"],
    "methods": ["GET", "HEAD", "OPTIONS", "POST"]
  }
}
```